**Q: I'm new to this. How does a WPF window get hold of the Zoom wrapper and hear about session changes?**

The SDK wrappers guide in the Zoom plugin (`partner-built/zoom-plugin` in the `anthropics/knowledge-work-plugins` repository) does both jobs in the `MainWindow` constructor. The file imports the `ZoomVideoSDK.Wrapper` namespace, which holds `ZoomSDKManager`, the C++/CLI class that exposes the native C++ Zoom SDK to C#. That class is a singleton, so the window reads `ZoomSDKManager.Instance` to get the shared object. It then attaches a handler to the `SessionStatusChanged` event.

```csharp
using ZoomVideoSDK.Wrapper;

public partial class MainWindow : Window
{
    private ZoomSDKManager _sdk;

    public MainWindow()
    {
        InitializeComponent();

        _sdk = ZoomSDKManager.Instance;
        _sdk.SessionStatusChanged += OnSessionStatusChanged;
    }
}
```